`BetaManagedAgentsSandboxSkillParams` and `BetaManagedAgentsSandboxSkill` describe a sandbox skill in Claude Managed Agents on Amazon Bedrock, which is a folder of skills for the session's sandbox. The second type is the form returned in API responses. Each is a union of two types:

```
BetaManagedAgentsSandboxSkillParams = BetaManagedAgentsSandboxPathSkillParams or BetaManagedAgentsS3MountSkillParams
BetaManagedAgentsSandboxSkill = BetaManagedAgentsSandboxPathSkill or BetaManagedAgentsS3MountSkill
```